# Bug report: "the export contains only the first page of Message Batches" (Anthropic TypeScript SDK)

**Reported behavior.** An export script built on the Anthropic TypeScript SDK should list every Message Batch, but entries are missing.

```typescript
const page = await client.messages.batches.list({ limit: 20 });
const exported = page.data;
```

**Cause.** List methods in the Claude API are paginated. Awaiting one produces a single page, and `page.data` holds only that page's items.

**Fix 1, automatic.** Remove the `await` from the call and iterate with `for await ... of`. Further pages are requested by the SDK as the loop advances.

```typescript
const exported = [];
for await (const messageBatch of client.messages.batches.list({ limit: 20 })) {
  exported.push(messageBatch);
}
```

**Fix 2, manual.** Keep the page object, ask `hasNextPage()` whether more exist, and load each with `getNextPage()`.

```typescript
let page = await client.messages.batches.list({ limit: 20 });
const exported = [...page.data];
while (page.hasNextPage()) {
  page = await page.getNextPage();
  exported.push(...page.data);
}
```

**Verifying.** At the default level, `'warn'`, only warnings and errors are shown. Set the `ANTHROPIC_LOG` environment variable to `debug` to see HTTP requests and responses. A `logLevel` option on the client overrides the variable, so check the constructor first. The five levels run `'debug'`, `'info'`, `'warn'`, `'error'`, `'off'`, from most output to none.

Debug output includes most bodies, where sensitive data might be visible, but not all of them. If a page request gets an error response that the SDK retries, that body is omitted. File upload and download bodies are omitted too, as are streamed responses, apart from an event the SDK can't parse.